**Q: One of our people holds two roles, and only one grants a connector. Which wins? And do these roles restrict everybody in our Claude Enterprise org?**

The grant wins: a member may use a connector when any RBAC Role they hold grants it. RBAC Roles do not restrict everybody, though. They limit only members whose organization role is `managed`.

A role grant is also not the last check. The Connector's `enabled` switch and its `tool_policies` still apply to a `managed` member whose role grants it. To see what each role grants for a given Connector, call the List Connector RBAC Roles endpoint, `GET /v1/organizations/connectors/{connector_id}/rbac_roles`, which is part of the beta Connectors API available to Claude Enterprise organizations only.